**Q: Small model = fast, big model = slow. Is that a safe rule for Claude?**

It holds for two measurements, usually. A smaller Claude model tends to have a shorter time to first token (TTFT, the wait before the first token arrives) and a higher output speed. It is unsafe as a rule about whole tasks. A smaller model that writes several times as many tokens can give its speed advantage back, and so can one that needs more calls to get through an agent loop. Picture a model that emits tokens twice as quickly but writes three times as many: its output takes longer overall. To find out what happens on your workload, run the candidates on an eval and compare seconds per completed task, with output tokens per task alongside.